Seeing an unfamiliar ID for a file you already uploaded is expected after you mount it in a Claude Managed Agents session (beta). The session holds its own copy, and that copy is referenced separately from the upload it came from. You do not need to count these session copies when tracking Files API storage, because they are not charged against your storage limits. The identifier for the copy is a newly created `file_id`.